When a PDF needs signatures from more than one person in a set sequence, the Claude marketplace plugin RIA Sign supports a signing order for it, and it handles a lone signer as well. A sender who wants to check who is signing can add optional identity checks, which take the form of a selfie and a photo of an ID.